While reviewing which apps Claude may reach, Wen gets a question from an engineering manager: which network addresses can Claude Code contact when it runs commands for developers? Wen looks through the list of connected apps and finds nothing that answers it.

The answer is in a different place. Claude Code's network reach is controlled by the allowed domains of the sandbox for its sandboxed Bash tool. Those domains are set in Claude Code's managed settings, which the organization's platform lead owns.

In a Claude Enterprise deployment, this is the connector question applied to the network. Connectors determine which applications Claude can access, and the sandbox's allowed domains determine where on the network Claude Code can go. Wen should bring the platform lead in and raise the allowed domains in the same conversation as the connector list.